**We're evaluating a Claude-based vulnerability scanner. Our grader maps an empty findings list to "clean". Any problem with that?**

There is one if empty, crashed, truncated or unparseable outputs end up with the same label. A grader must separate two events: the model asserting a negative, such as "no vulnerabilities found", and the model failing to produce an answer at all.

When both collapse into "clean", a runner that errors on every input scores identically to one that examined the code carefully and found nothing. The score can no longer show you that the pipeline is broken. Give "no answer" different handling from "negative answer". Look for this flaw in detection, classification and retrieval evals, wherever "none" is a valid answer.